**Adding SSH connections without displacing a user-applied configuration**

Claude Desktop stops reading the configuration that users applied locally if an administrator puts the SSH connections key into Claude Desktop's own profile, its registry policy or its Linux file. An administrator who wants to offer pre-configured SSH connections on those devices therefore uses a different location, Claude Code's managed settings, and adds the `sshConfigs` key there.